An agent reviewing a climbing gym's membership system insists that a billing bug is still present, although a colleague fixed it and merged the change an hour ago. The developer opens the Git host and sees the fix there.

The explanation is timing. In self-hosted Claude Managed Agents, a session starts with the repository cloned in its sandbox, and the server doesn't refresh that clone afterward. The session began before the colleague's merge, so the sandbox holds the older state of the code.

Newer commits arrive when the agent fetches them, and the developer should ask for that directly, for example: "Fetch the latest commits, then check the billing module again." The same instruction is useful whenever other people have committed to the repository since the session was created.